**Q: I want managed-agent sessions to run in containers on my own Cloudflare account. Is there a worked example, and how does it start a container?**

Yes. The anthropics/claude-quickstarts repository has a demo in `managed-agents/self-hosted-sandboxes/cloudflare-containers/` that runs managed-agent sessions in Cloudflare Containers. It relies on a self-hosted environment, which acts as a work queue of sessions waiting to be claimed. A Cloudflare Worker, defined in `src/index.ts`, receives Anthropic's `session.status_run_started` webhook and verifies it with `client.beta.webhooks.unwrap()`. The Worker then drains the environment's work queue. For every session it claims, it starts a separate container, so each session gets one container of its own.